A principal barred from creating, deleting and archiving vaults on Claude Platform on AWS may still do all three to the credentials inside them. The AWS IAM wildcards `aws-external-anthropic:Create*`, `Delete*` and `Archive*` match `CreateVault`, `DeleteVault` and `ArchiveVault`, but the credential write routes under `/v1/vaults/{id}/credentials` map to a fourth action. That action is `UpdateVault`, and it must be denied with the other three before all writes under `/v1/vaults` are blocked.